**Q: I've written a new user-facing helper for the Anthropic Ruby SDK. My understanding is that I add an example and a `helpers.md` section, and the wider user docs aren't in this repo at all. Have I got that right?**

You have. The CLAUDE.md guide in anthropic-sdk-ruby says that new user-facing helpers usually come with an example and a section in `helpers.md`, using a current public model id like the neighbouring examples do. User documentation beyond `helpers.md` lives outside the repository, and the guide points to CONTRIBUTING.md on that subject. Since those docs aren't part of your change, state in the pull request what needs documenting.